Drift, revision or bug: these are the three labels Claude assigns to each place where a student's finished code departs from the spec the student wrote beforehand. Having classified a divergence, Claude asks a neutral question, free of accusation, so that the explanation comes from the student. Within Maieutic, the third-place project of the Built with Opus 4.7 hackathon, this step is the core of the tool and is named the Intent-Diff Review.